Counsel for a retailer names two state attorneys general and a European data protection authority as bodies he follows. He expects the tool to know their feed addresses already and is surprised to be asked.

That is deliberate in `/regulatory-legal:cold-start-interview`, the setup skill of the regulatory-legal plugin in Anthropic's claude-for-legal repository. For regulators other than US federal agencies (state AGs, California's CPPA, EU DPAs, sector-specific regulators and non-US regulators), Claude asks for his preferred feed URL or directs him to the agency's website to find the current feed. The skill's reason: "Feed URLs change; don't rely on a cached list." If one of his regulators has no known free feed, Claude flags it, asks how he currently tracks that regulator, and records the manual-entry fallback, under which he pastes developments in himself.